Two spans named `anthropic.messages.create`, one nested directly under the other, are expected in an OpenTelemetry trace of a Claude API request. They describe one request from two sides. The child was emitted by the Claude API inside Anthropic and appears after you register a Console destination for your backend; it is not available on Amazon Bedrock, Google Vertex AI or Microsoft Foundry. The parent was emitted by the `anthropic` SDK as it sent the request. In this beta feature, the span kind separates them: SERVER for the child, CLIENT for the parent.